**Questions and answers: skills, plugins and "Chat and Cowork unified" in Claude analytics**

*What is the basic record of skill use in the Claude organization Analytics API?*
It is `AnalyticsSkillActivity`, the per-skill activity data for a given day.

*Which objects describe a skill in a particular product?*
For a single skill on a given day, Claude.ai activity is in `AnalyticsSkillChatMetrics`, Claude Code activity is in `AnalyticsSkillClaudeCodeMetrics`, and Cowork activity is in `AnalyticsSkillCoworkMetrics`.

*What does "Chat and Cowork unified" refer to in these type names?*
It is something that members can have turned on. The API has dedicated objects, with `ChatCoworkUnified` in their names, for activity recorded while it was on.

*How is a skill's use in Chat and Cowork unified reported?*
`AnalyticsSkillChatCoworkUnifiedMetrics` covers it for one day, in two parts. The `chat` part holds the skill's use in chat conversations, and the `sessions` part holds its use in Cowork sessions. The API also defines `AnalyticsSkillChatCoworkUnifiedChatMetrics` for use in chat conversations and `AnalyticsSkillChatCoworkUnifiedSessionsMetrics` for use in Cowork sessions, both recorded while members had Chat and Cowork unified turned on.

*Is the plugin counterpart described the same way?*
Its description is narrower. `AnalyticsPluginChatCoworkUnifiedMetrics` records a plugin's use in Cowork sessions while members had Chat and Cowork unified turned on. The skill object spans both chat conversations and Cowork sessions, whereas the plugin object is defined in terms of Cowork sessions.